Aisha's recruiting platform holds interviews through the Zoom Video SDK for Web. Candidates want to blur a messy room, show a picture behind them, try it first, or go back to the real room.

The Stream method `updateVirtualBackgroundImage(image)` sets the virtual background. There are three options: `'blur'` blurs the background, a custom image URL shows that image, and `undefined` removes the virtual background. `previewVirtualBackground(canvas, image)` previews a choice, and `stopPreviewVirtualBackground()` ends the preview. The status comes from `getVirtualbackgroundStatus()`, which returns a `VirtualBackgroundStatus`; that method name has a lowercase "b" in "background".

```typescript
await stream.previewVirtualBackground(canvas, 'blur');
await stream.stopPreviewVirtualBackground();
await stream.updateVirtualBackgroundImage('https://example.com/image.jpg');
await stream.updateVirtualBackgroundImage(undefined); // remove
const status = stream.getVirtualbackgroundStatus();
```